**Q: Where do the client-level options come from in the Claude C# SDK? I'm writing a small setup class that only configures the client, and later a Vertex variant of it.**

For the standard setup class, a single import covers both the client and its configuration. The `Anthropic` namespace of the Anthropic C# SDK holds `AnthropicClient` along with the top-level options:

```csharp
using Anthropic;
```

Your Vertex variant needs more than that line. Platform clients such as `AnthropicVertexClient` are not part of the `Anthropic` namespace. They ship in their own NuGet packages, so you add the package for that platform and import its namespace, which for Vertex is `Anthropic.Vertex`. The Bedrock, Foundry and AWS clients are likewise packaged separately, each with its own namespace.